Priya, a doctoral student, received paid access to Claude as a birthday present in March. She wants to save it for the stretch when she drafts her dissertation, which she expects to begin in about fourteen months, so she starred the email and planned to forget about it.

Waiting that long would cost her the present. A Claude gift subscription expires 365 days after the purchase date, and the count starts on the day the giver bought it, not the day Priya opens the email or first thinks about using it. She should ask the sender when it was purchased and redeem it before the 365 days run out. To do so, she clicks "Redeem your gift" in the email while on the web, or enters her gift code at claude.ai/gift/redeem.